Piloting means running a newly built eval runner for a Claude app once before relying on it. The claude-api skill's build-eval workflow sizes the pilot by cost: the full input set if that is cheap, a handful of inputs if it is not. The step that follows is inspection. Before any metric is computed, open the result row that the runner wrote and read it, because the number the runner printed is not enough to check its output.